**Q: Say I have Claude summarize a meeting while using Anthropic's productivity plugin. Will action items land in my task list without my approval? I'd hate to find ten surprise entries.**

They shouldn't. When summarizing meetings or conversations, the plugin's task-management skill tells Claude to offer to add the tasks it extracts to your list in `TASKS.md`. It names three kinds: commitments you made (its example is "I'll send that over"), action items assigned to you, and follow-ups that were mentioned. The skill then sets a condition: "Ask before adding - don't auto-add without confirmation." Claude is instructed to propose the extracted tasks and add them only after you confirm.